**Razorpay plugin: refund tools**

The Razorpay plugin for Claude has four refund tools, and refunds are among the records that its marketplace listing says users can query through natural conversation. Two of the four names end in `for_payment`. The listing gives them in this order.

```
fetch_refund
fetch_all_refunds
fetch_multiple_refunds_for_payment
fetch_specific_refund_for_payment
```